The editors of a news site noticed that their headline assistant started behaving differently last week, and the hand-kept spreadsheet of configuration changes is out of date. Claude Managed Agents already keeps this history, since every update that changes an agent creates a new version. The Ruby SDK lists all versions of one agent through the `client.beta` namespace:

```ruby
client.beta.agents.versions.list(agent.id).auto_paging_each do |version|
  puts "Version #{version.version}: #{version.updated_at.iso8601}"
end
```

`versions.list` takes the agent ID, and `auto_paging_each` iterates over the results so the block runs for every version. Each item exposes `version` and an `updated_at` timestamp, which `.iso8601` formats as text. The site's developer compares those timestamps with the day of the editors' first complaint to see which version appeared around then.